**Where Claude Code keeps the organization sign-in on each operating system**

Helping a colleague whose sign-in seems to have vanished, help-desk technician Omar searches a Mac for a credentials file and finds none. He needs to know where Claude Code in the terminal puts the sign-in that fetches the Enterprise Admin Console settings.

Claude Code keeps that sign-in in its credential store on the developer's computer, along with the sign-in to the organization's gateway or Amazon Bedrock proxy. The store differs by platform:

- **macOS**: the Keychain, or the file `.credentials.json` if the Keychain refuses the write
- **Linux**: the file `.credentials.json`
- **Windows**: that file or Windows Credential Manager

The file lives in Claude Code's configuration directory, which is `~/.claude` by default. On this Mac, Omar looks in the Keychain first and checks for `.credentials.json` afterward.